Claude Tag read-only mode, the control that has claude.ai and Slack refuse certain manual changes, doesn't lock a Claude Tag setting that the Claude Tag API doesn't manage. Two groups can still change such a setting while the mode is on: organization owners, and other people who can save that setting on a channel. The Claude Tag API itself is in beta, and only Claude Enterprise organizations have it.